**Worked Example: Asking the Semrush Plugin for Claude a Question**

Suppose a marketer has added the Semrush plugin to Claude and wants to study a rival's website. The plugin is used in natural language, so the marketer writes an ordinary request:

> "Give me an overview of this competitor's domain, and tell me about its backlinks and keywords."

According to the plugin's Claude marketplace listing, a user who asks a question receives a structured answer built on real data.

**The data behind the answer.** The request touches three of the four data figures that the listing claims. For the domain, there are 808 million domain profiles. For backlinks, which are links to a site from other sites, the stated count is 43 trillion. For keywords, the terms that people search for, the figure is 28.6 billion. The fourth figure is 142 geo databases.

**The tools on offer.** Semrush provides 14 tools in this plugin. Four have names that echo the wording of the marketer's request: `domain_overview`, `competitors_research`, `backlinks_research` and `keyword_research`. The other ten are `execute_report`, `get_report_schema`, `audience_research`, `organic_research`, `paid_search_research`, `position_tracking`, `projects`, `shopping_research`, `site_audit` and `traffic_overview`.

**A follow-up.** The marketer could continue in the same way with a second plain question, such as "What does this competitor's traffic look like?" The tool whose name matches that subject is `traffic_overview`.